**Working at a terminal, day to day**

A developer who is coding interactively, or who has a single task to run from the terminal, is not embedding an agent in an application. The Claude Agent SDK, a Python and TypeScript library, addresses that embedding case. Interactive development and one-off terminal tasks call for the interface designed for daily interactive use: the Claude Code CLI.